One flat percentage doesn't describe the contract that a procurement manager at a game studio signed: it lists separate prices for input, output and cached tokens on Sonnet 4.6. He wants Claude Code's `/usage` figures to follow them.

His administrator uses the `overrides` field of `modelPricing`, a managed-only setting in Claude Code v2.1.242 or later. `overrides` maps a model ID to a rate object with `input`, `output`, `cacheRead`, `cacheWrite5m` and `cacheWrite1h`. Every rate is in USD per million tokens and falls between 0 and 10000. With example contract numbers in `managed-settings.json`:

```json
{
  "modelPricing": {
    "overrides": {
      "claude-sonnet-4-6": {
        "input": 2.4,
        "output": 12,
        "cacheRead": 0.24,
        "cacheWrite5m": 3,
        "cacheWrite1h": 4.8
      }
    }
  }
}
```

Versions before v2.1.334 require the legacy `cacheWrite` rate in the row. The administrator supplies the numbers, since Claude Code doesn't read them from the contract or the Claude Console.